A museum's exhibit-loan assistant has three questions pending for a curator. She answers one, an error flashes by, and the developer's cleanup routine wipes the other two questions from her screen, treating the work as dead.

That cleanup is premature. The assistant runs on Claude Managed Agents (beta, header `managed-agents-2026-04-01`) with async tools, in which tool calls come from scripts and a call can wait on the developer for an answer. The error was an `exhausted` one (a `session.error` whose `retry_status` has the type `exhausted`) from outside a model request, and it came as the server started to run the thread again.

Because the thread was at `requires_action` and a call still waited, the idle event carries `requires_action` again and the scripts stay open. The routine should check the idle reason and keep both questions visible. The curator's answer stays unread until the thread gets its next input.